A bookkeeping tool has a table fed by a Claude API list call, with an arrow that flips the sort direction. The front end keeps the user's current position when the arrow is clicked and sends it along with the new direction, and paging breaks at that point.

On Claude API list endpoints that support sorting, the `order` query parameter sets the direction, either `asc` or `desc`. The `page` query parameter carries an opaque cursor taken from a previous response. A `page` cursor is only valid with the `order` it was created with, so a cursor from a `desc` response can't be reused with `asc`.

```
?order=desc
?order=desc&page=<cursor from a desc response>
?order=asc
```

The first two lines page within one direction. The third shows the fix: on a flip, the tool drops the stored cursor, requests the first page with the new `order`, and continues with the fresh cursors.